**To keep thread counts tidy, I'd like to give my Anthropic Java client one fixed-size pool for both `completionExecutor` and `streamHandlerExecutor`. Any reason not to?**

Yes: don't pass the same bounded executor to both. In the Anthropic Java SDK, the `streamHandlerExecutor` runs handlers for async streams, and each async stream holds one of its threads until the stream ends. The completion executor starts async requests, processes their responses and runs chained callbacks.

When both settings point to one pool with a limited number of threads, a few open streams could take every thread. All other async calls would then be delayed. If you want bounded pools, give each setting its own.